Claude Security is used by security teams to scan their codebases for vulnerabilities and to review suggested patches. Anthropic announced that its webinar "The State of Cybersecurity," scheduled for Nov 5, 2026, would show how teams do this, with the stated goal that attendees could start fixing vulnerabilities right away. Practical first steps for managing vulnerabilities with Claude were also on the announced agenda.